**Claude for PowerPoint: an overview**

Claude for PowerPoint, which also goes by the name Claude in PowerPoint, brings Claude into the presentation app itself. A person who uses it can build a presentation and edit it without leaving PowerPoint, so the work of drafting slides happens in the same app as the deck.

The interaction is based on description. The user says what they need, and Claude responds by generating slides. Those slides are made to match the user's brand guidelines, so the output is meant to look like it belongs to the user's organization.

Two kinds of task make up the basics. The first is creation: given a prompt, Claude for PowerPoint can produce a new deck. The second is revision: it can edit the content of slides. Because it does both, Claude for PowerPoint is more than a generator of first drafts. Someone preparing a quarterly update, for instance, could ask for an initial deck on the quarter's results and afterward ask Claude to change what one of the slides says, all inside PowerPoint.

A short summary for recall: the product is Claude for PowerPoint, the place it works is the PowerPoint app, the input is a description of what is needed, and the result is new or edited slides that follow the user's brand guidelines.